**Lesson plan: a 60-minute introduction to Claude for a coding club**

*Audience:* students who can program but have never called an AI model.
*Goal:* everyone knows what Claude does well, has a route to a first API call, and knows where to ask for help afterward.

**Minutes 0–10: meet Claude.** Send students to https://claude.ai, the place to chat with Claude. Let them ask a question of their own. Explain that building Claude into a program follows a separate path, covered later in the hour.

**Minutes 10–20: strengths.** Claude is Anthropic's family of large language models. Put the current lineup on the board: Claude Fable 5.2, Claude Opus 5.6, Claude Sonnet 5.6 and Claude Haiku 5.5. Next to it, write the six areas in which Anthropic says these models excel:

1. reasoning
2. coding
3. multilingual tasks
4. long-context handling
5. honesty
6. image processing

Ask each student to name a project idea that draws on at least one of the six.

**Minutes 20–35: set up.** Open platform.claude.com/docs/en/home, the starting point for building with Claude. Students work through its three decisions in turn: which model to use, how to build, and which SDK (software development kit) to install.

**Minutes 35–55: first call.** Move to the Quickstart at platform.claude.com/docs/en/get-started, which teaches how to make a first API call in minutes. Pair students who finish early with those who are stuck.

**Minutes 55–60: after the club ends.** Give out two addresses for later questions. Anthropic's support team is at https://support.claude.com/, and the Discord community is at https://www.anthropic.com/discord.